Before adjusting seat tiers in Claude for Government, an organization owner may want to know which changes can shift people who already have a seat. Mapping directory groups to tiers can move some of them onto another tier. Current seat holders stay put, by contrast, when the number of seats allocated to a tier changes or when the tier's ordering value changes. Those two values are the tier's **Limit** and its **Sort order**.